**After a Claude request with web search comes back, can I work out its full cost from the response's token numbers?**

Only the token part. A Claude API response to a tool use request reports input and output token counts in its `usage` metrics, exactly as it does for any other request, so `usage` is the place to read token consumption.

Tokens are not the whole cost for some server tools, which are tools that Anthropic runs on its infrastructure. Web search and code execution add usage-based charges on top of tokens, each at its own rates, and web search charges per search performed. For your request, price the tokens from `usage` at the model's rates, then add the web search charge.